Seventeen bars crowd the slide that a hospital group's budget officer has built to show why costs moved away from plan. The bars are in no order, some have no labels, and a colleague says the picture is unreadable.

Her slide is a waterfall chart, which steps from a starting value to an ending value through signed drivers. The variance-analysis skill in Anthropic's finance plugin gives six best practices for it:

1. Order drivers from largest positive to largest negative, or in logical business sequence.
2. Keep to 5-8 drivers maximum and aggregate smaller items into "Other".
3. Verify that it reconciles: start + drivers = end.
4. In visual charts, use green for favorable and red for unfavorable.
5. Label each bar with its amount and a brief description.
6. Include a "Total Variance" summary bar.

Following these, she would cut to eight drivers at most, one of them "Other", and recheck the sum.